**The ten-minute limit on Code Mode code**

Ten minutes is how long Claude's JavaScript can run in Claude Code's experimental Code Mode when it isn't running in the background. During that period, for example through a lengthy test run, you get no reply until the code ends. From v2.1.328, the clock ignores the time that a tool's permission prompt holds you up in Manual or `acceptEdits` mode, while earlier versions charged that time against the limit. This limit belongs to the waiting behavior, in which Claude holds its answer for the result.